The Copy/Paste Validation Commands in the Zoom Apps SDK preflight runbook (partner-built Zoom plugin, anthropics/knowledge-work-plugins) are three `curl` calls that test a Zoom App's endpoints: the app URL, the OAuth callback URL and the backend token/config endpoint.

```bash
# 1) Verify app URL is reachable and returns HTML
curl -sS -i "$ZOOM_APP_URL"

# 2) Verify OAuth callback URL is reachable
curl -sS -i "$ZOOM_APP_CALLBACK_URL"

# 3) Verify backend token/config endpoint returns JSON
curl -sS -i "$ZOOM_APP_BASE_URL/api/config"
```

The expected result is HTTP 200/3xx with valid HTML or JSON. Generic 404/502 pages are not the expected result.